**Sample notice to a project owner after an administrator deletes the project**

An administrator who removes a project in the new projects experience with the Compliance API's Delete project endpoint (Claude Enterprise only) can adapt this message for the project's owner.

> **Subject: Your "Spring catalog" project has been deleted**
>
> Hi Priya,
>
> The delete returned 200, which means that the project is gone. Several things connected with it may still exist, and some of them need your attention.
>
> **Scheduled tasks.** Deleting a project ends only some of its tasks, so others may still be running. If you own any, you can delete them in claude.ai. Please pass this on to teammates who own tasks.
>
> **Files on machines.** Whatever the project's sessions left on your computer, on a teammate's computer, or on our self-hosted runner was not removed.
>
> **Your uploads.** When you attached the price sheet to a message, the project kept a separate copy. Removing the project, or just that copy, can leave the file you uploaded where it was.
>
> **Chats.** Some chats can remain. The delete can also affect chats in other projects or in none: if you opened a chat from a Cowork session that was removed, that chat can stop taking messages, and you shouldn't rely on it remaining.
>
> **Sessions.** The delete is not a full sweep. Some of the project's remote sessions can remain. Because this project was upgraded from a classic project, sessions from before the upgrade can remain as well.
>
> Daniel

Leave out the final sentence about the upgrade if the project was never a classic project.